**Create Plugin Version: where error codes appear**

Create Plugin Version (`POST /v1/organizations/plugins/{plugin_id}/versions`) is the Plugins API endpoint that uploads a new version of an organization-owned Plugin. When it fails with one of its own error codes, such as `skill_name_taken` or `registration_pending`, the code is the value of `error.details.error_code` in the response body. Like any other method, the endpoint can also return the general HTTP errors. The Plugins API is available to Claude Enterprise organizations only; Claude Platform (Claude Console) organizations and organizations with HIPAA readiness enabled cannot use it.